The ticket at a catering company reads "build a screen that shows Claude spend per client code." Before writing any code, the developer checks whether such a screen already exists, and it does.

Claude Enterprise organizations can label claude.ai projects with project tags. Each has a tag key (the category, such as `cost_code`) and a value (the code, such as `CC-4410`). The spend by project or tag page, under **Organization settings** in claude.ai, adds up usage and cost for each value. Open `https://claude.ai/admin-settings/usage/projects` and group by the tag key.

These totals aren't limited to tags on projects, because tags on chats and sessions are counted too. A recent tag change can take some hours to reach the figures. Setting the tags from code goes through the Admin API for project tags, which is in beta for eligible Claude Enterprise organizations.